# Finding the GovTribe Tool That Names Your Subject

GovTribe's Claude marketplace listing says that it brings U.S. procurement intelligence into AI workflows. By the listing's account, users can track agency spending patterns, explore teaming partners, analyze vendor competition, and find relevant opportunities across federal, state and local agencies. This guide sorts some of GovTribe's tools by the subject in each tool's name; it leaves aside the contract tools.

**When the question concerns federal grants,** four tools apply by name. `Search_Federal_Grant_Opportunities` names opportunities, `Search_Federal_Grant_Awards` names awards, `Search_Federal_Grant_Sub_Awards` names sub-awards, and `Search_Federal_Grant_Programs` names programs.

**For other federal records,** GovTribe lists `Search_Federal_Forecasts` for forecasts, `Search_Federal_Transactions` for transactions and `Search_Federal_Agencies` for agencies.

**If the subject is a major defense program,** the matching tool is `Search_Major_Defense_Programs`.

**A question about vendors or contacts** points to `Search_Vendors` or `Search_Contacts`.

**Files and news** have a tool each. `Search_Government_Files` covers government files, and `Search_Government_Related_News_Articles` covers news articles related to government.

**Category lookups** are split between two tools. `Search_Naics_Categories` searches NAICS categories, and `Search_Psc_Categories` searches PSC categories. The tool names spell these abbreviations with only the first letter capitalized, as `Naics` and `Psc`.